**Briefing for buyers: reading the bid comparison table**

The supplier-quote-request skill in Claude for Manufacturing produces one comparison table for each quantity break, that is, for each order quantity the quote package asked suppliers to price. The columns are Supplier, Approval, Unit price, Extended (unit × qty), Tooling, MOQ, Lead time FA / production, Clauses, Exceptions, Validity, Readiness and Source. FA stands for first article and MOQ for minimum order quantity.

**Readiness.** This column carries the status derived in step 13 of the skill: *ready for buyer review*, or *provisional* along with whatever is still open. No second full table repeats approval, readiness or open requirements. Evidence for each prerequisite sits in the detail below, which can be collapsed but is never removed.

**Extended.** The figure is unit price multiplied by break quantity, computed. Where a bid has no unit price at that break, the row reads *not quoted per unit* and shows the supplier's own wording from `as_quoted` beside it. A lot price that appears divided is labelled *derived from a lot price, not quoted* and takes no part in the ranking.

**First-order total.** An extra column appears whenever any bid carries tooling. It adds one-time tooling to the extended price and is labelled *includes one-time tooling*. Its purpose is to expose a bid that is cheaper per piece yet dearer after tooling is counted.

**MOQ.** A row is flagged when the supplier's MOQ is above the break quantity, since the price does not buy that quantity.

**Source.** Every table must have this column. It names each bid's file and page, sheet or email, for example `bid_example-finishing_2026-10-22.txt`, and a general phrase such as "the bid files" will not do. A buyer who cannot trace a figure back will re-key it.